**Q: How can I tell if I've boxed my research project in too tightly?**

The Parameter Fixation Strategy skill in Anthropic's bio-research plugin calls such a project over-constrained, meaning too many of its defining choices (system, question, tool and so on) are fixed. The skill lists four warning signs.

The first is phrasing: the project sounds like "Use X to study Y in Z." The second is fragility, where everything fails when one assumption fails. The third is that you are attached to HOW more than WHAT. The fourth is that you are forcing a technique-application match, which the skill warns against in its advice not to force tools into the wrong problems.